# How to turn on Claude Code Review for every repository in a GitHub organization

Code Review has Claude review pull requests on Anthropic infrastructure. An Owner or Claude Ship admin of a Claude organization can enable it for an entire GitHub organization instead of adding repositories one by one.

**Before you start**, confirm all three requirements:

1. The GitHub account you connected to Claude is an owner of the GitHub organization.
2. The organization lives on github.com. A personal GitHub account isn't eligible.
3. A monthly spend limit is set, either for your Claude organization or for Code Review.

**Steps**

1. On claude.ai, open **Organization settings > Claude Ship**.
2. Find the GitHub organization's row in the **Repositories** table and click **Edit**.
3. Select a **Review runs** option, which decides when pull requests get reviewed:
   * **Once after PR creation**
   * **After every push**
   * **Manual (@claude review)**
   * **Off**, the extra choice on an organization row beyond the three a repository has
4. Confirm.

**What gets covered.** Code Review now applies to the repositories in that organization that the Claude GitHub App can access, and to repositories added later. Expect this to matter for your bill, because covering an organization can raise spend significantly. The option you pick also replaces the setting of repositories you had configured individually, except those turned off on their own rows.

**If the app has limited access.** When the Claude GitHub App was installed on selected repositories rather than all of them, Claude reviews only that selection. To bring in the remaining repositories, change the app's repository access on GitHub.